Whenever someone at his logistics firm asks about tuition reimbursement, Kwame digs up the right document, copies the relevant pages into a chat, and then has to note where each paragraph came from. He would like the searching and the references handled for him.

The policy-lookup skill in Anthropic's human-resources plugin covers this case when a knowledge base is connected. The skill refers to that connector by the placeholder `~~knowledge base`. With it in place, the skill tells Claude to search the employee handbook and policy documents automatically, so nothing needs to be pasted. It also tells Claude to cite the specific document, section and page number behind the answer. Once Kwame connects the firm's knowledge base, he can run `/policy-lookup tuition reimbursement` and check the cited page himself. Without that connection, he would still paste the handbook in by hand.